$0.25 per million tokens is the reduced cache read price that Anthropic announced in a changelog entry covering two new models. No single cache read rate holds across every Claude model, so the number has to be tied to the models it was announced for. In this case those are Claude Fable 5.1, the successor to Claude Fable 5, and Claude Mythos 5.1.